Zero data retention (ZDR) eligibility extends to OpenTelemetry API tracing on Claude Platform, with `/v1/messages` as the applicable endpoint and with restrictions for Covered Models. A span has no separate eligibility; it matches the feature that produced it. Claude Managed Agents isn't eligible for ZDR, so the spans from Managed Agents sessions aren't eligible either.